**How many tools a searchable catalog can hold**

Ten thousand is the ceiling on catalog size for an agent that discovers its tools on demand in the Claude Agent SDK. A catalog of a few thousand tools fits within that number, while one above 10,000 exceeds it. The limit belongs to tool search, the feature that holds tool definitions back from the context window until the agent searches for a capability.